**What's the minimum role a new hire needs to apply changes to our agents from their own login?**

A developer role. On the Claude API, a login used with the Anthropic Terraform provider acts with the signed-in person's own role. Creating, changing or destroying Claude Managed Agents agents, deployments, vaults, vault credentials or environments takes at least developer.

The role can be held in either of two places: the organization, or the workspace that the login acts in. At the workspace level, Workspace Limited Developer also qualifies.

If the new hire has only a lower role, such as user or billing, they can read those five kinds of resources, but the API refuses to create, change or destroy them. Skills and memory follow different role rules.